When the menus and labels of Claude switch from English to French after a user picks French, that is the automatic interface update at work. Choosing the language is the last step the user performs. This behavior belongs to the "Language" section, found through the profile icon in Claude on web and desktop.